**Never paged the Compliance API before. When does a scheduled Security posture read stop asking for more?**

It stops when a page comes back with `has_more` set to false. Until then, each run requests the next page from the Activity Feed by passing the page's `last_id` as `after_id`:

```text
query = activity_types[]=org_security_control_attestation_updated
      & created_at.gte={now - 4 hours}
      & order=asc
      & limit=5000
cursor = null
loop:
  if cursor is null:
    page = GET /v1/compliance/activities?{query}
  else:
    page = GET /v1/compliance/activities?{query}&after_id={cursor}
  for activity in page.data:
    if activity.id is not in stored_ids:
      store(activity)
      add activity.id to stored_ids
  if not page.has_more: break
  cursor = page.last_id
```

The cursor begins as null on each run, so every run covers the past 4 hours and saves only activities with an unseen `id`. Pick the frequency from your alerting needs; every 5 minutes is one example.